**Contract structure in Word, and what still needs a human check**

Contracts tend to rely on multi-level legal numbering, defined terms, cross-references between clauses, and standard structures. A lawyer working in Microsoft Word can expect these common patterns to be recognized by Claude for Word, Anthropic's add-in available on Pro, Max, Team, and Enterprise plans. The lawyer remains responsible for verifying the result, confirming that what the add-in produces fits the specific requirements of the work and lines up with the firm's standard positions.